So that nothing gets lost from one step to the next while a VillageSQL (MySQL) extension is being built, every phase of the build leaves tracked artifacts behind. Architecture docs, limitation logs, acceptance criteria and test output are the kinds named in the Claude marketplace listing for VillageSQL Skills. The workflow that keeps this record belongs to the plugin's `vsql-extension-builder` skill.